**Q: Claude for iOS creates the event details fine, but the event won't open properly on my phone. I use a different calendar app than I used to. Where should I look?**

Three checks apply when calendar events from Claude for iOS aren't opening correctly. Verify first that you have a calendar app installed on the device. Then check that your preferred calendar app is set as the default for calendar events, which is worth confirming since you changed apps. Last, make sure the calendar app you're trying to use is up to date. If events still misbehave after that, try restarting Claude for iOS or updating it to the latest version from the App Store.